**`@anthropic-ai/sdk ^1.0.0` in the Vercel quickstart**

`@anthropic-ai/sdk ^1.0.0` is the TypeScript SDK version range used in two places by the Vercel self-hosted sandbox quickstart (anthropics/claude-quickstarts). The webhook function, `api/webhook.ts`, depends on it, and so does the `npm install` that runs inside each Vercel Sandbox. Because the range is shared, the worker API available to the runner inside the sandbox matches the one the function was built against.